Membership in the right Claude Console organization may mean there is nothing to ask for: where the organization already has access, a member signs in to the Claude Console and switches to it. Anyone outside such an organization contacts their Anthropic account team and makes a request. Those are the ways to gain access to self-hosted Claude Managed Agents.